List prices are a precondition for a session budget in Claude Managed Agents, the hard cap on spend at public list rates. Creating a budgeted session returns a 400 if the agent, or any roster agent it may delegate to (the advisor's model included), uses a model with no list price. Should such a model enter the usage of a budgeted session that is already running, changes to the budget are rejected. Resuming then requires removing the budget, which can never be re-added.